HD video, meaning 720P or 1080P, has a prerequisite in the Zoom Video SDK for Web that must be met at initialization. The Zoom plugin for Claude's video-rendering guide states that both resolutions need WebRTC mode. An app turns that mode on by including `webrtc: true` in the options object it hands to `client.init()`, before requesting `VideoQuality.Video_720P` or `VideoQuality.Video_1080P` from `attachVideo()`.

```javascript
await client.init('en-US', 'Global', {
  patchJsMedia: true,
  webrtc: true,
});
```